**If every email has the prospect's company name dropped into it, that counts as personalized outreach for grow-pipeline, doesn't it?**

No. The grow-pipeline skill in Anthropic's small-business plugin tells Claude not to merge a company name into a template and call it personalized. It gives a simple test: "If the message could go to anyone with two words changed, it is not ready." Swapping in a name is exactly the kind of two-word change that fails this test. The outreach step works from ranked prospects that each carry a reason to contact them, along with the owner's voice profile, so a draft has more to draw on than a name.